**Q: I'm new to the Zoom plugin for Claude. Is there one place in it that lists every Zoom Accounts API endpoint, and where does that list come from?**

Yes. The Zoom plugin, a partner-built Claude plugin in Anthropic's GitHub repository anthropics/knowledge-work-plugins, has a rest-api skill containing the file `references/accounts.md`. Its full path is `partner-built/zoom-plugin/skills/rest-api/references/accounts.md`. The file describes itself as the authoritative endpoint inventory for the Zoom Accounts API. It mirrors the official Zoom API Hub OpenAPI document for that product area, and the methods and paths that it lists are generated from the `paths` object of that API Hub document. Each entry gives the HTTP method, the endpoint, a summary and the operation ID.